**Q: scvi-tools training not converging. First steps?**

Insufficient epochs, poor hyperparameters or data issues are the causes named in the troubleshooting guide that comes with the scvi-tools skill in Anthropic's Bio-Research plugin (anthropics/knowledge-work-plugins). The guide's first suggestion is to train longer, with `max_epochs=400`. Its second is to look at the training curves: the model records ELBO (evidence lower bound) values in `model.history`, and plotting `elbo_train` against `elbo_validation` per epoch lets you inspect both curves together.

```python
model.train(max_epochs=400)

import matplotlib.pyplot as plt
plt.plot(model.history['elbo_train'])
plt.plot(model.history['elbo_validation'])
plt.xlabel('Epoch')
plt.ylabel('ELBO')
plt.legend(['Train', 'Validation'])
```